**Q: We've got an LLM-based agent on Domino and I'd like tracing on it. What does Claude's Domino Data Lab plugin actually add to the application?**

The relevant slash command in the Domino Data Lab plugin, listed in the Claude marketplace, is this one:

```
/domino-trace-setup
```

It sets up GenAI tracing for an agent or an LLM application, and it does so by adding three things: Domino SDK imports, `@add_tracing` decorators, and `DominoRun` context. Your agent is within its scope, and an LLM application that isn't an agent is covered by `/domino-trace-setup` as well.